A thin research result should be visible to the lawyer instead of being quietly patched over. If Westlaw, EUR-Lex, a regulator site or a firm platform, whichever is configured, returns little or nothing on how a regime defines its risk tiers or triggers, Claude is to say what came back and halt, drawing on neither the web nor model knowledge without permission. Anthropic's claude-for-legal repository names this the "No silent supplement" rule, and it appears in the aia-generation skill, which runs AI impact assessments in the ai-governance-legal plugin.